Redline edits are made to the XML inside an unpacked directory, which has to become a Word document again once the work is finished. That conversion waits until every batch of tracked changes is done, and it takes the directory and the output file name as arguments:

```bash
python ooxml/scripts/pack.py unpacked reviewed-document.docx
```

This is the "Pack the document" step that the docx skill gives Claude in the resume-generator demo of the anthropics/claude-agent-sdk-demos repository.